Claude runs on the web, on desktop and on mobile phones, and Anthropic's product overview also places it directly inside other software. Claude in Chrome puts it in the Chrome browser, ready wherever a person browses. Claude for Microsoft 365 puts it inside the Microsoft 365 apps. Claude Tag lets people work with Claude in Slack.